**Is there a verbosity setting for legal summaries?**

*Reviewers want a brief, plain overview of each regulatory filing. I went hunting for an API option that shortens Claude's summaries. What should I be changing?*

Change the prompt. Claude adapts to different summarization styles, and the wording of your instructions steers three things: how verbose the summary is, how much technical terminology it includes, and whether it gives a high-level or low-level view of the document. For your reviewers, add lines like these to the user message:

```text
Keep each section brief.
Use little technical terminology.
Give a high-level summary of the filing.
```

When someone later needs the close-up version, flip those instructions: ask for more detail, more technical terms, and a lower-level treatment of the same document.